**Longer Claude Code tasks without dropping all permission checks**

Running a long task in Claude Code can mean frequent approval prompts under the default permissions, or no checks at all with `--dangerously-skip-permissions`. Anthropic offers an option between the two, aimed at fewer interruptions and at less risk than skipping every permission. Anthropic characterizes this option as the safer alternative to that flag for long-running work. Its name is auto mode, announced on March 24, 2026.